Priyanka inherited a Mac app that embeds Zoom meetings, and she wanted to know which release the guidance she was reading had been written against before she trusted it for her own build.

She was using the partner-built Zoom plugin for Claude, which lives in Anthropic's knowledge-work-plugins GitHub repository and helps plan, build and debug Zoom integrations. Its macOS Meeting SDK reference, titled "macOS Versioning and Compatibility", records two observed versions. The local SDK package it saw was `v6.7.6.75900`. Its documentation baseline was the macOS Meeting SDK docs tree that was current when the docs were crawled.

Priyanka could therefore compare her project's package number with `v6.7.6.75900`. She also knew that the docs baseline was a snapshot taken at crawl time.